**An unrelated side project started throwing 400s after our admin enabled HIPAA readiness. Could those be connected?**

They could be. HIPAA readiness on the Claude API is enforced at the organization level, so non-HIPAA workloads in the same organization might get a `400` error. One example: a request from a HIPAA-enabled organization that sends the `thinking-display-titles-2026-12-01` beta header returns a `400`. Move workloads that don't require HIPAA readiness to a separate organization.

The reverse inference is unsafe. Receiving no error doesn't show that a feature is covered. A non-eligible feature remains outside HIPAA readiness even if the request succeeds, so don't send protected health information (PHI) through it. Requests that include the browser use tool, for instance, aren't blocked, although the tool isn't covered.